**Addressing a memory after its path changes**

When a text document in a memory store moves to a different path, an application using the Claude API on Amazon Bedrock (beta) can keep referring to it with the same value as before. Retrieve, update, and delete all identify the document, called a memory, by something that a path change leaves untouched. That stable value is the memory's ID (`mem_...`), which fills `{memory_id}` in the Retrieve a Memory route:

```
GET /anthropic/v1/memory_stores/{memory_store_id}/memories/{memory_id}
```